**How renewal works for tokens issued to Managed Agents agents**

To renew an access token for a Claude Managed Agents agent, Anthropic signs another workload authorization grant, the JWT that identifies the agent and its organization to your authorization server. A fresh grant is the renewal mechanism, so your server should leave out the refresh token when it answers the token request. Include `expires_in` in the response so that the renewal can happen before the current token lapses. Workload authorization grants are a beta capability offered on request.